**Would switching from Anthropic's own API to a third-party cloud provider make Claude's responses reproducible for identical requests?**

No. Non-determinism applies to inference through third-party cloud providers just as it applies to Anthropic's first-party inference service, so changing where you call Claude does not remove it. On either route, two API calls with identical inputs might return different outputs. Setting temperature, the parameter that controls randomness in text generation, to 0 doesn't close the gap either: results at 0 are still not fully deterministic. A lower temperature does keep output nearer to the most probable phrasing and answers, but your application shouldn't depend on getting the exact same text back each time.